The `timeFormat` setting in Claude Code (v2.1.257 or later), which styles the times shown in the interface, has four presets. `"auto"` is the same as leaving the key unset: each time keeps its built-in format, which follows your locale on the turn duration message. `"12-hour"` and `"24-hour"` select those clocks. `"24-hour-utc"` writes a 24-hour clock in UTC with `Z` after the minutes, as in `18:05Z`, and Claude Code ignores the `timeZone` setting for it. To choose a preset, run `/config` and set **Time format**.

```json
{
  "timeFormat": "24-hour-utc"
}
```